**The user filled in the form my MCP task asked for. How do I send the answer back? I assumed `taskId` goes straight in params like it does for `tasks/get`.**

It goes somewhere else for this call. In the persistent workflow example of MCP proposal SEP-2322 (Multi Round-Trip Requests, created 2026-02-03), the client calls `tasks/input_response` and identifies the task through `_meta` inside the params. Each answer in `inputResponses` uses the same key as the input request it fulfills, `echo_input` here:

```json
{
  "jsonrpc": "2.0",
  "id": 4,
  "method": "tasks/input_response",
  "params": {
    "inputResponses": {
      "echo_input": {
        "action": "accept",
        "content": { "input": "Hello World!" }
      }
    },
    "_meta": {
      "io.modelcontextprotocol/related-task": {
        "taskId": "echo_dc792e24-01b5-4c0a-abcb-0559848ca3c5"
      }
    }
  }
}
```

SEP-2322 is a historical record; the current MCP specification is authoritative.